Getting 1M tokens of context behind a gateway or custom base URL once meant choosing the "1M context" option in Claude Desktop; without that choice, the window was 200K. On 2026-10-01, v2.19675.0 made 1M tokens the default context window for third-party (3P) deployments set up this way. The models covered were Fable 5 and later, Sonnet 5 and later, and Opus 4.7 and later.